**When an MCP server should limit `includeContext` to `"none"`**

Under Model Context Protocol (MCP) version 2026-07-28, a server SHOULD send only `includeContext: "none"`, or leave the parameter out, unless the client has declared support for context inclusion in LLM sampling. That declaration is deprecated, as is the whole sampling capability (SEP-2577, kept in the specification for at least twelve months). The client makes it in `ClientCapabilities` through the `context` sub-field of `sampling`:

```json
{
  "sampling": {
    "context": {}
  }
}
```